**Q: I've been going through the schema for the Claude Tag Slack workspace resource in Anthropic's Terraform provider. My understanding is that the workspace level under `sources` identifies the workspace with an `slws_` ID and not Slack's `T...` ID. Have I got that right?**

Yes. In `anthropic_beta_claude_tag_slack_workspace`, both `sources.enabled.slack_workspace` and `sources.environment_id.slack_workspace` expose a read-only string named `slack_workspace_id`. It holds the workspace's identifier, which starts with `slws_`. These blocks sit inside `sources`, which reports the settings level that each setting comes from.

```
sources.enabled.slack_workspace.slack_workspace_id
sources.environment_id.slack_workspace.slack_workspace_id
```

Slack's own identifier for the workspace, starting with `T`, such as `T0123ABCD`, is found separately in the resource's read-only `slack.workspace_id`. The provider is in public beta, so breaking changes may occur.